Cached and uncached tokens are reported separately in a Claude Managed Agents (beta) session's `usage`. Tokens served from the prompt cache show up in `cache_read_input_tokens`. Tokens that created cache entries are divided by lifetime into `ephemeral_5m_input_tokens` and `ephemeral_1h_input_tokens`, both under `cache_creation`. Uncached input, summed over every model call in the session, goes to `input_tokens`, and the output total for the same calls goes to `output_tokens`.